**Q: Email-agent demo, Claude Agent SDK. Agent proposes some actions mid-chat. How do they reach the browser?**

They arrive as a WebSocket message of type `action_instances`. The Actions Specification (v2) of the email-agent demo in the claude-agent-sdk-demos repository gives it this shape:

```typescript
{
  type: "action_instances",
  actions: ActionInstance[],
  sessionId: string
}
```

An `ActionInstance` is an action template that the agent has filled in with precise parameters during the conversation, such as a payment reminder for one particular invoice. The array field is named `actions`, not `instances`, and the message also carries a `sessionId` string. Don't confuse it with `action_templates`, which the server sends on connection and which lists the templates themselves.